**When Opus 4.1 arrived in Claude Code**

Opus moved to version 4.1 in Claude Code on August 5, 2025. About two weeks earlier, on July 23, 2025, release 1.0.55 had clarified the knowledge cutoff for the Opus 4 and Sonnet 4 models. The release that carried the step up to Opus 4.1 was Claude Code version 1.0.69.